Which merchant, operator and time zone the commerce-agents scheduled digest runs as is decided through environment variables. With none of them set, Anthropic's `run_morning_digest.py` script runs for the retail example's mock merchant `acme-retail`, under the operator name `scheduled-digest`, and takes today to be the machine's local date. To change the merchant, set `MERCHANT_ID`. The operator name comes from `MERCHANT_OPERATOR`, and the variable for the time zone is `MERCHANT_TIMEZONE`.